"Claude for Nonprofits: Moving Your Workflow Beyond Chat", an Anthropic webinar, makes a claim about which nonprofit teams get the most from Claude: "The teams getting outsized value have moved at least one workflow past chat." One of the session's stated learning goals is to explain why work done in chat doesn't compound, and what changes the moment a team adds a Project, a Skill or a Connector.